**The `Task` object an MCP server returns**

The `Task` object describes a newly created task in MCP Tasks, the Model Context Protocol extension for long-running work. It contains a unique `taskId`, an initial status, `ttlMs` (the task's TTL), and `pollIntervalMs` (the suggested polling interval). A server sends it with `resultType: "task"` when a request will be long-running and the client has declared support for the extension. The task must be durably created before the response goes out.